A meal-kit company keeps its TypeScript services in one repository, with a shared test helper asserting that the Claude key leaves in `X-Api-Key`. After the move to v1 of `@anthropic-ai/sdk`, which uses API version `2026-10-21`, the assertion passes for some services and fails for others.

The split follows the package. In v1, the `apiKey` option and `ANTHROPIC_API_KEY` are sent as `Authorization: Bearer <key>`, the header the `authToken` option already uses. So are `apiKey` and `ANTHROPIC_AWS_API_KEY` in `@anthropic-ai/aws-sdk`. Two packages behave as before: `apiKey` in `@anthropic-ai/foundry-sdk` still goes out as `X-Api-Key`, and `apiKey` in `@anthropic-ai/bedrock-sdk` was already a bearer token.

The helper should expect `X-Api-Key` for the Foundry services and `Authorization` for the others named here. Move those three companion packages to v1 in the same upgrade, or the package manager installs a second, older copy of `@anthropic-ai/sdk` for them.